Replacing a broad grant with a hand-written IAM policy for Claude Platform on AWS means adding `sts:GetWebIdentityToken` and `sts:TagGetWebIdentityToken` explicitly, since custom policies must supply both. No addition is needed for a principal that has administrator access. The same is true for a principal attached to one of three AWS managed policies that already carry these actions: `AnthropicReadOnlyAccess`, `AnthropicLimitedAccess` or `AnthropicFullAccess`.